**Troubleshooting: Claude Code CLI commands that stop after updating to 2.1.359**

These entries cover changes in Claude Code 2.1.359 (January 5, 2027). `claude --version` shows the installed version.

*Symptom: `claude --bg` exits with an error about its arguments.*
This release made `--bg` reject arguments it could misread. Three examples are a run-together option such as `-c-verbose`, a `--resume` value that starts with a dash, and piped text that is one dash-led word. Type the options apart:

```
claude --bg -c --verbose
```

*Symptom: a command with `--bg` between an option and its value fails.*
The forms `claude --teleport --bg <session>`, `claude -w --bg <name>` and `claude --resume --bg <id>` began exiting with an error in some cases when no prompt is typed. Move the value ahead of `--bg`:

```
claude -w <name> --bg
```

*Symptom: a resumed session prompts first, or a `-p` run stops.*
`--continue`, `--resume` and `/resume` were changed to ask before continuing a session that came from another provider. When `-p` is given, Claude Code doesn't ask; it stops.

*Symptom: an allow from your permission tool is refused.*
`--permission-prompt-tool` began refusing an allow whose `updated_input` differs from the tool's input. If the permission tool changes the input, it must send the new value under the camelCase name `updatedInput`.